Voyage AI's domain-specific lineup of embedding models covers three fields:

| Model | Intended use |
| --- | --- |
| `voyage-law-2` | Legal tasks |
| `voyage-code-4` | Code retrieval and agentic coding |
| `voyage-finance-2` | Finance-related tasks |

An embedding model converts input text into a vector of numbers so that software can measure how close two texts are in meaning. These three sit alongside Voyage AI's general-purpose models, such as `voyage-4`. They come from Voyage AI by MongoDB rather than from Anthropic, which offers no embedding model of its own.